Wen is writing a generic admin panel for a game studio's Claude setup. Every kind of record gets the same buttons: add, view, edit, list and remove. For one kind of record, her editor's autocomplete offers nothing to connect to the edit button, and she assumes she has made a typo.

There is no typo. The targets of a Claude Tag bundle are managed in the Anthropic TypeScript SDK through the beta namespace `client.beta.organization.claudeTag.bundles.targets`, which has four methods: `create`, `retrieve`, `list` and `delete`. A bundle is an organization-level Claude Tag resource with targets and domains nested under it. `bundles.domains` has an `update` method, but `bundles.targets` does not.

```ts
const targets = client.beta.organization.claudeTag.bundles.targets;

await targets.create(bundleID, { ...params });
await targets.retrieve(targetID, { ...params });
await targets.list(bundleID, { ...params });
await targets.delete(targetID, { ...params });
```

`client` is the SDK client and `params` stands for each call's request parameters. Wen drops the edit button for targets.